The monitoring box at a small marina-berth reservation company is known to everyone by its IP address, and it speaks plain HTTP. The developer wants Claude API traces from the booking assistant to land there.

Claude Platform's OpenTelemetry export fits the goal, but the box needs work first. The Claude API delivers traces to an OTLP/HTTP endpoint, and that endpoint has to meet several conditions. It must accept protobuf encoding, it must be served at an HTTPS URL on port 443, and the URL must use a hostname, as in `https://gateway.example.com/otlp`, because an IP address isn't accepted. The organization also needs credentials for the endpoint, such as an API key.

With those in place, someone with the admin role in the Claude Console organization adds a destination, the configuration that tells the API where the endpoint is and how to authenticate with it.